**A project message block that won't loosen on older Claude Code versions**

If a project's `.claude/settings.json` holds or refuses messages from other sessions and no setting of yours lets more of them in, check the Claude Code version. Releases earlier than v2.1.361 gave no other source, including managed settings and the `--settings` flag, the power to relax a `hold` or `refuse` in that file. The value in question belongs to the `crossSessionInbound` key.